**Q: Am I right that the onboarding template in the email-sequence skill of Anthropic's Marketing plugin saves the upgrade pitch for the very end?**

Yes. The onboarding template in the `email-sequence` skill is 5-7 emails over 14-21 days, and its closing step is an upgrade prompt or next steps. The series opens with a welcome that sets expectations, followed by a quick win to demonstrate value. After that come a core feature deep dive, an advanced feature or integration, and social proof and community. A check-in with a feedback request sits just before the final email. Like the skill's other templates, it is a starting framework that Claude is told to adapt in length and content to the user's goal and audience.